**Do I need to restructure my loop to add more tools?**

*My hand-written Claude API loop handles one tool fine. I figured a second tool means a second loop or a rewrite. True?*

The loop that sends requests and returns tool results stays the same. What you add is a dispatcher: a function that looks at the tool name Claude requested and runs the matching code. In TypeScript, a `switch` statement does it:

```typescript
const getWeather = (city) => `${city} today: 34F, snow flurries`;
const getForecast = (city) => `${city}, next three days: 38F, 45F, and 52F, sunny`;

function runTool(name, input) {
  switch (name) {
    case "get_weather":
      return getWeather(input.city);
    case "get_forecast":
      return getForecast(input.city);
  }
}
```

Call `runTool(block.name, block.input)` for each `tool_use` block in the response. A third tool takes two edits: put its definition in the `tools` array and give the switch another case.